**Which release let TypeScript code read the raw response object?**

A developer who wants the raw response object from a Claude API request made through the Anthropic TypeScript SDK needs version 0.6.0 or later, since that release, dated 2023-08-12, brought client support for accessing it. Related additions for streams came much later: `.withResponse()` on streams arrived in 0.35.0 (2025-01-21), and streams exposed a `response` property in 0.36.0 (2025-01-23).